**Q: Got a 400 when adding a new version of our plugin. What are the possibilities?**

On the Claude Enterprise Plugins API, `POST /v1/organizations/plugins/{plugin_id}/versions` (Create Plugin Version) has three specific error codes that share HTTP status 400:

- `cmek_key_disabled`
- `cmek_key_network_blocked`
- `unsupported_charset`

Because the status is identical for all three, the number 400 alone won't tell you which one you hit. Parse the response body and look at `error.details.error_code` to tell them apart. Remember too that this endpoint, like every other method, can return the general HTTP errors, so the three codes above are the endpoint's own 400s rather than a complete list of the ways a request can fail.